An either-or choice can arise for a long-running Claude API agent that needs older content cleared or summarized and also wants to stop uploading its full history. If the upload saving rules out context editing or compaction, the two options are timed side by side as competing setups. Any substitute for the excluded feature alters the model's input, which calls for a repeat recall check on the eval. The upload-saving option in this comparison is the message thread.